**Printing only the text of Claude's answer**

To display what Claude wrote, a script has to pick the text out of a response that may also contain tool calls or thinking. Assuming there is just one text block often works for basic replies, but the Claude API can return multiple blocks. The reliable habit is to visit every item in `response.content` and compare `block.type` with `"text"` before reading `block.text`. In the Anthropic TypeScript SDK, with `client` created by `new Anthropic()`:

```typescript
const response = await client.messages.create({
  model: "claude-sonnet-5",
  max_tokens: 2048,
  messages: [{ role: "user", content: "Hello, Claude" }],
});

for (const block of response.content) {
  if (block.type === "text") {
    console.log(block.text);
  }
}
```